# Security Briefing: What Retiring Roots, Sampling and Logging Means for MCP

SEP-2577, the Model Context Protocol (MCP) proposal created on 2026-04-14 to deprecate three core features, assessed the overall security effect as net positive and found that deprecation introduces no new security concerns. The benefit it described was uneven across the features.

| Feature | What it does | Risk named in SEP-2577 | Effect of removal |
| - | - | - | - |
| Sampling (`sampling/createMessage`) | Servers request LLM completions through the client | Prompt injection and data exfiltration | Reduces this risk |
| Roots (`roots/list`) | Servers receive information about the client's filesystem | Attempted directory traversal, or access to files outside intended boundaries | Reduces this risk |
| Logging (`logging/setLevel`, `notifications/message`) | Servers send log messages to the client | Minimal implications | Simplifies the protocol surface area |

Sampling ranked as the most security-sensitive of the three. A server's ability to ask for completions by way of the client is itself the attack surface that the SEP pointed to.

The concern with Roots was about disclosure. The feature tells a server something about the client's filesystem, and a server could use that root information to try to reach files that it was not meant to touch.

Logging carried little security weight. The security case for dropping it was a simpler protocol surface.

One point of timing matters for a risk assessment. The SEP attached each reduction in risk to removing the feature. Throughout the deprecation period, the three features continue to work identically and nothing changes at the wire level. A reviewer should not treat a deprecated label on Sampling or Roots as a mitigation, because a deployment that still uses them has the same behavior as before.

SEP-2577 is Final and preserved as a historical record, so requirements should be confirmed against the current MCP specification and its changelog.